A platform administrator, Tomás, is auditing the tool restrictions his team wrote a while ago. One blocklist is meant to keep an agent from pulling the results of background jobs. Nothing complains at startup, so he assumes the entry still works.

```python
from claude_agent_sdk import ClaudeAgentOptions

options = ClaudeAgentOptions(disallowed_tools=["TaskOutput", "BashOutput"])
```

Silence proves nothing here. Claude Code v2.1.277 removed the `TaskOutput` tool, which also answered to the alias `BashOutput`. With the tool gone, an entry in the Python Agent SDK's `disallowed_tools` option that names either one is ignored, and no warning appears. A deny rule naming either one is ignored in the same quiet way.

On v2.1.277 and later, both entries above have no effect, so Tomás can delete them. He should also note that Claude now reads a background task's output file with `Read`, a tool that these entries never named.